**`allow_mcp_servers` default in limited networking**

`allow_mcp_servers` is a boolean in the `limited` networking configuration of the Claude API's beta Create Environment endpoint (`POST /v1/environments`). It permits outbound access to MCP server endpoints configured on the agent, beyond the domains in `allowed_hosts`. Its default is `false`, so a request that chooses `limited` networking without mentioning it gets back a `config.networking` like this:

```json
{
  "allow_mcp_servers": false,
  "allow_package_managers": true,
  "allowed_hosts": ["api.example.com"],
  "type": "limited"
}
```